# Design note: planning organization webhooks around key outages and endpoint limits

This note covers a monitoring service that receives Claude API organization webhooks (beta), which are events about the organization sent to registered URLs called endpoints. It assumes that the default workspace uses a customer-managed encryption key, a key kept in the organization's key management service (KMS).

**Do not rely on webhooks alone to detect key trouble.** An endpoint depends on the key once the key has encrypted any of its values. While Anthropic can't use that key, dependent endpoints receive no deliveries of any event type, which includes `external_key.failed`. The service therefore runs a daily catch-up that lists and validates the keys directly.

**Expect management calls to fail during an outage.** Get and delete requests fail for dependent endpoints. One dependent endpoint is enough to make list requests fail for all of them, and create, update, and replace-secret requests usually fail for all endpoints too. Registering a substitute endpoint mid-incident is not a dependable fallback.

**Treat undelivered events as lost.** Anthropic discards them without a later resend. Since the endpoints remain enabled and deliveries resume when the key is usable, recovery consists of running the catch-up.

**Guard key deletion.** Deleting the key in the KMS turns those failures permanent and leaves the organization unable to create another endpoint, so the deletion runbook must name webhooks as a dependency.

**Budget the endpoints.** The ceiling is 32 organization webhook endpoints per organization, and a request that would go past it gets a `400`. Two enabled endpoints may not use the same URL, and an attempt returns a `409`. A receiver that wants several event types at one URL lists them all in a single endpoint's `enabled_events`.